A technical writer moves between tools during the day. He edits documentation in his IDE, runs commands in a terminal, and sometimes asks quick questions in a browser chat at claude.ai. He has installed the Baton plugin to keep track of tasks across sessions and wonders whether it will follow him everywhere.

Baton runs in Claude Code, and that covers three places: the terminal, the IDE, and the Code tab of the desktop app. The browser chat is different. In a claude.ai chat, Baton's hooks do not load. Those four local hooks are what keep each task's folder and logbook in order, so for work he wants Baton to track, he should use one of the three Claude Code surfaces and not the chat.